Integration and Synthesis (Skill 8), a phase of the scientific-problem-selection workflow in Anthropic's Bio-Research plugin, ends with a two-part checkpoint: "Can you communicate your project compellingly in 1 minute, 5 minutes, and 1 page? Do all pieces fit together coherently?" The phase also contains a literature step, Literature Integration Point 6, which gathers final references for the integrated plan, key papers for each section of it, and communication examples from field leaders.